Splitting Claude Platform usage or cost by project and by model in one report limits the range to 3 days:

```text
group_by[]=claude_project_id&group_by[]=model
```

The same cap holds for any project or project tag grouping combined with another dimension like `model`, and up to 5 project tags can be grouped. Hourly (`1h`) and minute (`1m`) buckets are unavailable, so `time_bucket_width` is `1d` or omitted. These limits are part of the Usage and Cost Analytics API's project reporting beta (`analytics-usage-cost-2026-08-24`).